The retention period for voice recordings shared from Claude is 30 days. After that, Anthropic removes access and deletes the recordings from its systems. Users don't have to wait: they can tap "Delete shared recordings" or delete their Claude account at any time. This applies to voice mode and dictation audio shared by opt-in from Claude for iOS and Android on Free, Pro, Max, and Ultra plans.